**Matching webinar, user and parameter problems to Zoom codes**

A webinar that doesn't exist or that the caller has no access to calls for checking the webinarId and scopes; Zoom reports it as HTTP 404 with code `3000`. An invalid userId, or wrong use of the `me` keyword, yields "User does not exist", which is HTTP 404 with code `1001`. A parameter of the wrong type or value gives HTTP 400 with code `124`. These pairings for the Zoom REST API appear in `common-errors.md`, a reference in the Zoom plugin of Anthropic's knowledge-work-plugins repository.